A ferry operator's chat agent handles fare refunds, which a supervisor must approve. The first design let Claude pass the passenger, the amount and a note saying that approval had come through.

With async tools on the Claude Messages API, the approval request can be answered with `status: "running"` while Claude keeps working, so a refund call may arrive early. A safer `issue_refund` tool takes only the refund's ID. The function behind it looks up that refund's approval and returns a `tool_result` with `status: "failed"` if there is none. In Python, where `approvals` and `pay_out` are the operator's own code:

```python
def issue_refund(refund_id):
    if approvals.find(refund_id) is None:
        return {"status": "failed", "text": "No approval for this refund."}
    return pay_out(refund_id)
```

The application copies that status and text into the `tool_result` block. A block can't carry both `status` and `is_error`.